**Questions about what a Compliance API session transcript contains**

*Which activity counts as a local session?* A local session runs on a user's machine while the user is signed in with a Claude Enterprise account. The products are Cowork in Claude Desktop, Claude Code (terminal, Claude Desktop, or IDE extension), Claude for Microsoft 365 (Excel, PowerPoint, Word, Outlook), the Claude Science desktop app, the Google Docs, Sheets, and Slides add-ins, and Claude in Chrome's classic side panel and scheduled shortcuts. Coverage of the last three is in beta.

*Does capture install software on the device?* No. Recording takes place server-side when requests reach the Claude API, and it gathers nothing beyond those requests.

*Can a transcript show every file or network action on the machine?* It cannot. File and network activity is visible only in tool calls and tool results. Anything that never reached the API, such as an unsent local file, is missing.

*Is long tool content complete?* By default, every tool input and every text entry in a tool result is cut at 10,000 bytes. You can request up to about 1 MiB. The same limits hold for remote sessions, which run in the cloud.

*What happens to files that are not text?* File contents are delivered through tool calls as text only. Local transcripts show a placeholder for other content, whereas remote transcripts omit it.

*Would OpenTelemetry logging show more tool detail?* For Cowork and Claude Code, OpenTelemetry captures prompts and responses according to its content-capture settings. Tool inputs arrive as truncated summaries, results as metadata like size and success, and files as paths. Claude Code can capture result content and file contents too, through an optional setting with a size cap.